**Case study: adding a CMEK key to a workspace already in production**

A document-summarizing service has run on Claude Platform for eight months. It uploads reports through the Files API, sends small attachments inline with requests, and runs nightly jobs on the Batch API. The team now wants customer-managed encryption keys (CMEK), so that a key it manages encrypts the stored data.

**Eligibility comes first.** A key attaches only to a workspace that has **Standard data retention** (30 days) or uses Enterprise Frontier Safeguards (beta). This rule governs how CMEK relates to zero data retention (ZDR). The team's workspace has Standard data retention, so the key can be attached.

**New work is covered.** Once the key takes effect, it encrypts message content and both kinds of attachment. A report uploaded with the Files API and a file sent inline are treated alike. Batch API data stored at rest is covered, and Skills API data at rest would be too if the service adopted that API.

**Older data is not.** A report uploaded the week before the key took effect remains encrypted with Anthropic's key. The workspace therefore holds data under two keys, divided by when it was written. Backups and snapshots inherit the customer's key.

**The prompt authors see a change.** They tune summaries in the Playground in the Claude Console. In this workspace, **History** and **Share** are now turned off, and new prompts and responses aren't saved in the browser, so an author who wants to keep a prompt copies it elsewhere.